The log line `something already exists at the memory store's path` tells you a self-hosted Claude Managed Agents (beta) worker found the store's location occupied. Another session on the same filesystem may be using it, or an earlier worker was killed before teardown and left the directory. Check which. When a worker is still running a session on that path, leave the directory alone, since that worker removes it on finishing. Otherwise delete the directory named in the log; its unsynced edits are lost.